A call to Claude Models on Google Cloud (Anthropic managed) is formatted exactly like a Claude API call. It targets a `/v1/{endpoint}` path and carries the `anthropic-version` header. The URL contains your workspace ID and finishes with a Claude API path such as `.../invoke/v1/messages`. Both the model and the streaming switch belong in the request body, as this fragment shows:

```json
{
  "model": "claude-haiku-4-5-20251001",
  "stream": true
}
```